**The extra workspace header on AWS**

Of the three example requests for Get Token Usage By Dimension, the beta token usage endpoint at `GET /v1/organizations/analytics/usage`, only the one for Claude Platform on AWS names a workspace in a header. The Claude API and Google Cloud (Anthropic managed) versions send just the version, beta and `Authorization` headers. Alongside its session token, the AWS version passes `$ANTHROPIC_AWS_WORKSPACE_ID` in `anthropic-workspace-id`:

```bash
-H "x-amz-security-token: $AWS_SESSION_TOKEN" \
-H "anthropic-workspace-id: $ANTHROPIC_AWS_WORKSPACE_ID"
```